One hour, another hour, and 10 minutes are the durations to plan around when connecting an AWS account to Anthropic so you can offer customers zero data retention (ZDR) on Amazon Bedrock. The first is the minimum time left in an AWS CLI session, which requires a role permitting longer sessions. The second is how long the link holding the application token keeps working. The third starts when the Verification Portal opens and covers the admin's sign-in, account link and acceptance of the terms. Should it lapse, repeat the **Request access in AWS** step.